**Checked `sandboxes.agents.x-k8s.io` on our GKE cluster for old API versions. That's the only CRD to look at, right? We self-host Claude Managed Agents.**

There are four. The other three are `sandboxclaims`, `sandboxtemplates` and `sandboxwarmpools`, and their names end in `.extensions.agents.x-k8s.io`. Print the stored Agent Sandbox API versions for all of them:

```bash
kubectl get crd sandboxes.agents.x-k8s.io -o jsonpath='{.status.storedVersions}'
kubectl get crd sandboxclaims.extensions.agents.x-k8s.io -o jsonpath='{.status.storedVersions}'
kubectl get crd sandboxtemplates.extensions.agents.x-k8s.io -o jsonpath='{.status.storedVersions}'
kubectl get crd sandboxwarmpools.extensions.agents.x-k8s.io -o jsonpath='{.status.storedVersions}'
```

If `v1alpha1` appears, your sandboxes need to migrate, because GKE's automatic upgrades replace that API with `v1beta1`. These commands cover only the cluster. You also need to read the `SandboxTemplate` API version in each environment's Helm manifest, since `v1alpha1` there calls for a migration as well.